Streaming a Claude API reply still lets you investigate a prompt cache miss. With the Python SDK, reference the prior response `r1`, consume `stream.text_stream`, and read the result from `stream.get_final_message()`. In this example, `SYSTEM` is the unchanged system prompt and `messages` is the extended conversation history.

```python
with client.beta.messages.stream(
    model="claude-opus-5-6",
    max_tokens=1024,
    cache_control={"type": "ephemeral"},
    system=SYSTEM,
    messages=messages,
    diagnostics={"previous_message_id": r1.id},
) as stream:
    for text in stream.text_stream:
        print(text, end="", flush=True)
    r2 = stream.get_final_message()

print(r2.diagnostics)
```

Within the stream itself, the complete cache diagnostics `diagnostics` field arrives on the `message_start` event.